**Saved the first-week-plan skill from the Claude Academy HR tutorial. How do I run it?**

Type `/first-week-plan` in a Claude chat. A skill, meaning a saved set of instructions for one task, is called with a slash followed by its name. This one drafts a new hire's first-week plan from your team's template. The tutorial runs it inside the People team project, where the template and other HR files are kept. Test it once in a new chat there, using the details of the hire you already planned for, and compare the two plans. For the next hire, swap in the new manager's notes first, then type the command with that person's details.